SEP-3398, titled "Release Cycle Updates," is a Process-type proposal for the Model Context Protocol (MCP). It establishes a predictable release cycle for the MCP specification. Kurtis Van Gent wrote it and also sponsored it on behalf of the Core Maintainers. The proposal was created on 2026-09-17 and accepted on 2026-10-14. Its status is Accepted, and its pull request is #3398.